How many execution threads does a Managed Agents session on Amazon Bedrock contain? At least one, and possibly more. In this beta part of the Claude API, each session has exactly one thread called the primary thread. Any additional threads are child threads, of which a session has zero or more, so a session without child threads consists of its primary thread alone.